An agent that has finished researching and is ready to write files wants a different set of tools for its second phase. Rewriting `tools` in the Claude API request would accomplish that at the price of the prompt cache, because the cached prefix would no longer match. Leaving `tools` untouched and appending the change preserves the prefix. On models where they are available, the blocks that do this are `tool_addition` for a new tool and `tool_removal` for one being retired.